`AsyncAnthropic`, the asynchronous client in the Anthropic Python SDK, can upload to the Claude Files API from a path. Giving `client.files.upload` a `pathlib.Path`, or any other `PathLike`, as `file` is async-safe, and the SDK does the reading.

```python
import anthropic
from pathlib import Path

client = anthropic.AsyncAnthropic()

async def upload_report():
    uploaded = await client.files.upload(file=Path("report.pdf"))
    return uploaded.id
```

No beta header is involved, and the SDK must be version 0.124.0 or later.